An agent in Claude Managed Agents (beta) can be given up to 256 tools, counted across all of its toolsets together. They may come from agent toolset, MCP toolset and custom tool configurations. An update swaps out the whole collection at once and does not add to it, and removing every tool takes an empty array or null:

```json
{"tools": []}
```

The field that carries these configurations is `tools`, in the body of Update Agent, `POST /v1/agents/{agent_id}`.